**Q: Which events mark the start and end of each model call in a Claude Managed Agents session on Bedrock?**

Two span events on the session stream do this. `span.model_request_start` is emitted when the agent initiates a model request. It has three fields: `type` (`"span.model_request_start"`), a string `id`, and `processed_at`, a date-time timestamp of when the request started. `span.model_request_end` is emitted when a model request completes.

Both arrive on `GET /anthropic/v1/sessions/{session_id}/events/stream` in the Managed Agents beta on Amazon Bedrock, typed `BetaManagedAgentsSpanModelRequestStartEvent` and `BetaManagedAgentsSpanModelRequestEndEvent`. The end event has a second job for clients that opt in to streaming previews with `event_deltas[]`: when a request ends early through an error or interrupt, it closes the preview.